Work in progress ends when a project in claude.ai's new projects experience is removed: a running remote session in that project stops. Two effects follow a successful removal. First, the deleted content disappears from Compliance API responses. After that, the stored content is erased, apart from what such a delete can leave behind, for example some remote sessions, some scheduled tasks and published artifacts. The endpoint with these effects is Delete project, available to Claude Enterprise organizations. It applies this way to projects with `is_coordinated: true`, in which Claude coordinates work in a single ongoing conversation.